**Q: What stops Qonto's AI agents from moving money on their own?**

Any action with a financial or customer relationship impact requires user confirmation in Qonto's agents. The review screen shows just enough to approve a transfer or to judge whether an insight's data is accurate. On the most sensitive use cases, deterministic checks sit alongside the model in the architecture. Sophie Cornay, Business Unit Manager of Qonto's AI Lab, said in Anthropic's case study that "Regulation is our moat." In her account the agent can prepare, recommend and give insights, but the user makes the decision: "AI doesn't reduce responsibility, it changes where it sits."